**Why the first Claude API call is not cheaper but later ones are**

No reduction on the opening request, followed by a much lower charge for the reused context on later requests, is the expected billing pattern of prompt caching on the Claude API. The lower price covers only the cached portion, such as a long system prompt sent again and again. How low it goes depends on the model, since each model has its own cache read price. Caching thus suits context that repeats.